**The `npm` marketplace source in Claude Code**

`npm` is a marketplace source type, meaning a description of where Claude Code fetches a `marketplace.json`, with one field, `package`. It doesn't work for loading: in `extraKnownMarketplaces` it fails with `NPM marketplace sources not yet implemented`. In the `strictKnownMarketplaces` allowlist and the `blockedMarketplaces` blocklist, the entry parses but matches nothing. It is separate from the `npm` plugin source, which fetches an individual plugin from a registry.